**Writing a scaffolding script for repo skills in Claude Managed Agents. What path should it generate?**

Generate `.claude/skills/<skill-name>/SKILL.md` at the repository root. Each skill gets its own directory, exactly one level below `.claude/skills`, and that is the only layout the session-start scan discovers in a repository mounted through the `github_repository` resource (cloud sandboxes only).

```text
.claude/skills/code-review/SKILL.md         discovered
.claude/skills/SKILL.md                     missed: no skill directory
.claude/skills/tools/code-review/SKILL.md   missed: nested too deep
```

Your script should therefore always create the skill directory, even for a repository with a single skill, and it should never insert grouping folders such as `tools/` between `.claude/skills` and the skill. The `SKILL.md` file uses the same format as custom skills uploaded through the Skills API.